Tracking who recently came into a Claude for Government organization got two sets of tools in release 2026.12.07.1. For totals, a daily chart and a count labeled **New members** appeared on the organization's **Analytics** page. For individuals, the **Users** page added the **Newest** sort and the **Joined** date.